A refused Claude Platform request doesn't always have a visible cause on the end customer's user profile. Anthropic can decline a request with that profile's ID for reasons outside what `enforcement_status` and `enforcement_actions` reveal. When you raise it with Anthropic, give both the profile's ID and the refused request's request ID. This can happen even to a profile whose status reads `unrestricted`, meaning it shows no open restriction or ban.